One request asks Claude for a standard deviation, another hands it an uploaded CSV, and a third wants a PNG chart back. With the Anthropic Python SDK, all three `client.messages.create(...)` calls can carry an identical `tools` value:

```python
tools=[{"type": "code_execution_20250825", "name": "code_execution"}]
```

The dated string under `type` selects the tool version, here the one covering Bash commands and file operations, which needs no `anthropic-beta` header. The `name` is `code_execution`. This entry enables the Claude API's code execution tool.